**Q: Valid values for `advisorModel` in Claude Code? And which file?**

Any settings file works: user, project, local or managed. The value is a string naming the model that answers Claude's calls to the server-side advisor tool. Use one of the aliases `"fable"`, `"opus"` or `"sonnet"`, each of which resolves to Claude Code's current default version of that model family, or give a full model ID such as `"claude-opus-5-5"`.

```json
{
  "advisorModel": "opus"
}
```

Two limits apply to the choice. The advisor has to be at least as capable as your main model, and `"fable"` requires Fable access. The advisor itself is deprecated and turns off starting in January 2027.